`users.list` in the TypeScript SDK accepts an options object when it lists an Anthropic organization's members through the Claude Admin API:

```typescript
client.beta.organization.users.list({ limit: 10 })
```

Sub-resources next to `users` whose names have more than one word are written in camelCase. TypeScript has `apiKeys`, `rateLimits`, `serviceAccounts` and `externalKeys`, which correspond to the Python SDK's `api_keys`, `rate_limits`, `service_accounts` and `external_keys`.